Freelance web developer Armando Suarez pays for an individual Max plan and uses Claude Code on client projects every day. A friend at a larger company showed him a dashboard with accepted lines of code and an acceptance percentage, and Armando spent half an hour hunting through his own settings for it.

The dashboard is Claude Code usage analytics, and he will not find it on his account: it is not available on individual Pro, Max, or Ultra plans at this time. The feature is meant for organizations. Owners and Primary Owners see it on Team plans. On Enterprise plans it reaches Owners, Primary Owners, and Admins, with a Chat + Claude Code seat for usage-based plans or a Premium seat for seat-based plans. Claude Console users in the Admin, Billing, or Developer role also have it.